**Logging which MCP tool was called and what it returned (Go)**

To see the server, tool name and input of an MCP call, plus whether it failed, loop over the content of the `client.Beta.Messages.New` response and switch on each block's type. For the beta MCP Connector in the Anthropic Go SDK, the error flag and raw content come from `BetaMCPToolResultBlock`, while the call details come from `BetaMCPToolUseBlock`.

```go
for _, block := range response.Content {
    switch b := block.AsAny().(type) {
    case anthropic.BetaMCPToolResultBlock:
        log.Println("is error:", b.IsError, "content:", b.JSON.Content.Raw())
    case anthropic.BetaMCPToolUseBlock:
        log.Println("server:", b.ServerName, "tool:", b.Name, "input:", b.Input)
    }
}
```